**`url_not_allowed` under `limited` networking**

`url_not_allowed` is the error result that a `web_fetch` call returns in Claude Managed Agents (beta header `managed-agents-2026-04-01`) when the session runs in a cloud environment with `limited` networking and the URL's host is not matched by `allowed_hosts`, the environment's host list. The `web_search` tool handles unmatched hosts differently at runtime: it leaves their results out.